The only security engineer at a small game studio, Tomasz, has two recurring worries. He forgets to kick off checks during release weeks, and problems that were reported earlier drop out of sight before anyone repairs them.

Both are addressed by the beta version of Claude Security that Anthropic announced on October 21, 2026. According to Anthropic, Claude Security no longer waits for someone to start a scan. It follows a team's repositories as the code changes, so coverage does not depend on Tomasz remembering to launch anything. It also stays on each finding, meaning each issue it has reported, until that finding is fixed. The version is in public beta for Claude Enterprise customers, and an admin has to enable it in the admin console before his studio can use it.